**When the basket no longer exists on an MCP server**

Suppose a model calls `add_item` on a Model Context Protocol (MCP) shopping cart server with a `basket_id` that has expired or that the server does not recognize. The model can recover by creating a fresh basket, provided it is told what happened. Under the non-normative guidance for stateful tools in MCP version 2026-07-28, the server should state that the handle is expired or unknown through a tool execution error, which is reported in the tool result with `isError: true`.